A recipe-scaling service calls Claude from Java, and something odd happens only on the staging server. The developer has scattered print statements around every call to see what is going on. The Anthropic Java SDK has logging of its own, switched on through an environment variable named `ANTHROPIC_LOG`, so enabling it takes no change to the application's code.

Setting the variable to `info` turns logging on:

```bash
export ANTHROPIC_LOG=info
```

If that output says too little about the staging problem, the value `debug` makes the logging more verbose:

```bash
export ANTHROPIC_LOG=debug
```

The developer exports the variable in the shell that launches the recipe service, starting with `info` and moving to `debug` when more detail is needed.